A product counsel is tired of verdicts that arrive either with no explanation or with two pages of it. He wants a short justification that he can verify before answering the design team.

In Anthropic's claude-for-legal repository, the privacy-legal plugin's use-case-triage skill (`/privacy-legal:use-case-triage`) asks Claude for 1-3 sentences of reasoning, and what those sentences cover depends on the classification.

For PROCEED, the reasoning says what makes the activity safe under current policy. For a PIA (Privacy Impact Assessment) or a DPIA (the data protection impact assessment that GDPR can mandate), it says what creates the obligation. For STOP, it names the specific policy commitment or principle that is in conflict. The reasoning sits directly beneath the classification and status lines of the output, and the plugin treats it as a draft that a lawyer reviews and verifies.